**Should I provision storage first for CMEK on Google Cloud?**

*Q: I'm about to create a bucket so we can bring our own encryption key to Claude Models on Google Cloud (Anthropic managed). Afterward I'll repeat everything for our Claude Platform on AWS account. Good plan?*

Two adjustments. First, a customer-managed key (CMEK) on Claude Models on Google Cloud (Anthropic managed) doesn't require a bucket. Open the Claude Console from the Google Cloud console, then follow the steps for your own key in "Add cloud resources." The role you need there is `roles/claude.admin`, not Organization Admin. Second, don't reuse those steps for AWS. Claude Platform on AWS has its own path, described in "Set up CMEK on Claude Platform on AWS." Attaching a key is permanent, so confirm your choice of key beforehand.